**Q: Both products have AWS in the picture, so do Claude Platform on AWS and Bedrock share a console and get billed the same way?**

They differ on both counts. Claude Platform on AWS is the Claude API platform billed through AWS Marketplace. You manage it in the Claude Console at `platform.claude.com`, which you access through the AWS Console, and in the AWS Console itself.

Claude in Amazon Bedrock is an AWS-native service. Its charges are billed as AWS service usage, and you manage it in the Amazon Bedrock console. That holds for both Bedrock offerings, `bedrock-mantle` and `bedrock-runtime`.